Priya leads a small backend team, and she is tired of a coding assistant answering questions from whatever stale notes it happens to find. She wants the assistant to draw on knowledge that her own team looks after and has checked. While browsing the Claude marketplace, she finds a plugin called Docsworth. Its listing describes it as "Team-owned, verified engineering knowledge for Claude Code."

The listing names two parts behind that description. One is an MCP server, which cites only canonical pages inside their review SLA. The other is a set of skills to draft, update and verify runbooks through PRs (pull requests). These are the listing's own claims about Docsworth. Priya can find the plugin at claude.com/marketplace/plugins/docsworth.